**Looking up past work from a Claude Desktop chat**

To find something discussed earlier, a user in a Chat conversation on Claude Desktop third-party (3P) can have Claude search and read previous chats and tasks, provided the app is at version 19.56994.0 or newer. Older versions give Claude no view of other chats or tasks. One kind of history stays out of reach on either side of that version line: Code sessions.